**Checking a Claude plugin before submitting it to the directory**

An author preparing a plugin for Anthropic's directory runs two checks in order, one local and one online. The local check, in Claude Code, confirms that the manifest and component files parse. The online check is the complete one, running every validation check, and it lives in the developer portal at https://claude.ai/directory/manage behind the **Validate** button. For a plugin folder named `expense-reports`, the local command that comes first is:

```bash
claude plugin validate ./expense-reports
```